How can requests from Anthropic arrive in a network that only ever dialed out? With Claude Platform's MCP tunnels, currently in research preview, the cloudflared container in your network opens a connection to the tunnel edge (Cloudflare's edge servers) and keeps it open. MCP requests then come back down that same connection, opposite to the way it was opened. This arrangement is what "outbound-only" names: the connection points out, while the requests it carries point in.